Comparing the number of returned channels with the page size is an unreliable stop test when paging through the beta Claude Tag API for Claude Enterprise organizations. With a limit of 50, a page might hold a dozen channels or zero and still point to another page. A loop that exits there makes a pagination mistake and skips whatever follows. The loop should exit only on a response without a cursor, which the JSON shows as `"next_page": null`.